**Q: I added the Productivity plugin for Claude Cowork expecting to find /my-voice in it. Isn't that one of its built-in commands?**

No, `/my-voice` is a custom skill that you create yourself: a saved profile of how you write. What the Productivity plugin ships with is `/memory-management`, a two-tier memory system that lets Claude save what it learns about how you work. Your `/my-voice` skill gets built on top of that. So adding the plugin gives you the memory piece, and you then produce the voice profile in Claude Cowork by having Claude read your sent messages or writing samples and saving the result as the skill.